A solo developer has scored two prompt versions of a Claude product-description writer and is scrolling through raw JSON rows to compare them. One page with the numbers side by side would serve him better.

The claude-api skill always extracts `build-report-lite.mjs`, located in its `shared/evals/report/` directory. Run with `node` or `bun` on the eval's flow directory, `.claude/hillclimb/<flow>/`, it produces a single static `report.html` containing:

- the per-variant summary, a variant being one version of the app such as `baseline` or `v1`
- a sortable per-case table with the primary metric per variant, split, tags and prompt
- a link to each trace file, the saved transcript of a case

The lite report inlines no transcripts and has no charts. To read a conversation, he follows the link to its trace file.